# How to bring Claude Tag back across a Slack Enterprise Grid

Use this procedure when `@Claude` mentions get neither a reaction nor a reply in any channel or direct message across a whole Slack Enterprise Grid, and nothing was changed in Claude.

## Why the whole Grid goes quiet

On Enterprise Grid, the Claude app behind Claude Tag can be installed with an organization-level authorization. Slack's side can revoke it while everything in Claude stays as it was. From then on Claude never receives the mentions, and every workspace in the Grid falls silent.

## Who can do the repair

You need to be a Slack org owner or org admin.

## Steps

1. Leave the existing app in place. Installing over the top is what carries your existing settings over, so don't uninstall.
2. Sign into one of the Grid's workspaces. The organization-level admin page is the wrong starting point, because the install option shows up only from inside a workspace.
3. Go to Claude for Slack at https://claude.com/claude-for-slack and select **Add to Slack**.
4. Choose **Install to entire organization**.
5. Mention `@Claude` anywhere.

## Confirming the repair

A successful reinstall gives the mention a reaction and a reply. The pairing, which links Slack to your Claude organization, survives the reinstall, so a normal answer means no further work remains. If Claude instead answers that the workspace isn't set up, the pairing has to be redone through the pairing flow.